**Q: New to Claude Code here. I usually type a one-line request and hope it works out what I mean. Is it worth writing more, or is that wasted effort?**

Writing more is worth it. The Claude Code team recommends writing a detailed spec before you hand work off to Claude Code. A spec here is simply a written description of what you want done. The reason is ambiguity: a detailed spec reduces it, and the more specific you are, the better the output.

As an example, "improve the search page" could mean many things. A request that names the behavior to change, the code involved and the result you expect leaves much less open to interpretation.